**Downsides of the Zoom Video SDK Raw Data Pipe on Windows?**

The partner-built Zoom plugin's Windows Video SDK guide, in Anthropic's knowledge-work-plugins repository, names four. The Raw Data Pipe, which hands your code YUV420 frames to convert and draw itself, is CPU intensive, and the YUV conversion can cause frame drops. Manual rendering may produce artifacts in the form of tearing. The approach is complex, leaving you more code to maintain. Finally, it is slower than the Canvas API, the alternative path in which the SDK renders the video into your window.